`usage`, spelled `Usage` in the C# and Go SDKs, is the field on a Claude Managed Agents (beta) session object that accumulates what the session has consumed. It gathers four kinds of information: token counts, server tool use, active time, and the tracked list cost. The totals are cumulative for the whole session. For the latest values, fetch the session after it has gone idle and read the field from the returned object.